**Q: If Claude Sonnet 5.6 draws on the same rate limits as Claude Sonnet 5.5, why am I being told to phase the rollout?**

Because a second limit is involved, and it isn't shared. On the Claude API, the two models do share rate limits, including any custom limits you have. Claude Sonnet 5.6 also has a ramp limit of its own, though, separate from Claude Sonnet 5.5's.

Shared rate limits therefore don't mean that you can move everything over at once. If you run heavy traffic on Claude Sonnet 5.5, shift it to `claude-sonnet-5-6` gradually, in steps, instead of cutting over in a single deploy.